**`deny_reason` and `reference_id`: two audiences**

`deny_reason` and `reference_id` are the optional fields of the verdict that an AI security server returns to Inference hooks (Claude Enterprise only). `deny_reason` is for the end user, who sees it on a deny; an allow ignores it, and on a file frame, the request sent for a file check, it might not get through. `reference_id` stays hidden from the user and is recorded on the denial's `inference_hooks_request_denied` compliance activity. Keep that identifier opaque, with no request content and no personal data in it.